**Quick syntax check after Claude edits a `.py` file**

*Python, text editor tool. Want to catch broken syntax after each edit. Simple way?*

Parse the file with `ast`. This Python helper runs after a change made through Claude's text editor tool (`str_replace_based_edit_tool`):

```python
import ast

def verify_changes(file_path):
    """Run tests or checks after making changes."""
    try:
        # For Python files, check for syntax errors
        if file_path.endswith(".py"):
            with open(file_path, "rb") as f:
                ast.parse(f.read(), file_path)
            return "Syntax check passed"
        return "No checks defined for this file type"
    except (OSError, SyntaxError, ValueError) as e:
        return f"Verification failed: {e}"
```

Paths ending in `.py` are opened in `"rb"` mode and handed to `ast.parse`, and a clean parse returns "Syntax check passed". Any other extension gets "No checks defined for this file type". An `OSError`, `SyntaxError` or `ValueError` is caught and returned as a string starting with "Verification failed:".